A landscaper types, "Why was my margin so thin last month?" His sister, who runs a dog-grooming salon, only wants her accounts matched to her payments with the problems marked, and nothing more. Anthropic's small-business plugin sends them to different skills. The landscaper's question is a trigger for the close-month skill, which fires when an owner asks why revenue or margin moved last month, and on the phrases "close the month," "month-end," "close the books," "reconcile," and "send the close packet to my accountant." Close-month runs the full chain of reconciliation, forecast refresh and packet distribution. The groomer wants only the reconciliation and its flags, with no forecast refresh and no packet distribution, so she is routed directly to month-end-prep, the skill that forms the first link of that chain.